**Hook events in Claude Code**

A hook event is a specific point in Claude Code's lifecycle, such as the start of a session (`SessionStart`) or the moment before a tool call executes (`PreToolUse`). Hooks are user-defined handlers, most often shell commands, registered under an event name in the `hooks` block of a settings file. When an event fires, Claude Code collects the hooks that match it and runs them in parallel. Two hooks that match the same event therefore start together, and neither waits for the other to finish.